Written explanations rarely stick for Tomasz, a freelance game programmer. He learns by watching someone do the work on screen, and he wants to see how experienced technical leaders put Claude Code's more advanced techniques to use before he tries them on a client project.

The on-demand Anthropic webinar "Claude Code Best Practices: Power User Insights from Lightspeed Portfolio Companies" suits him because it includes live demonstrations. They show subagents and hooks, two of the advanced Claude Code techniques the session covers, along with advanced workflows. Anthropic's description of the webinar says these are what "top technical leaders use to 10x their productivity." That 10x figure is Anthropic's claim about those leaders. Tomasz can reach the session from its page at https://claude.com/resources/webinars/claude-code-best-practices-lightspeed and watch the demonstrations between projects.